A research agent compares industrial suppliers over many turns and lets the Claude API summarize the history once it grows long. Its error handler treats every declined response alike: remove the last user turn and start over. One day the declined response contains a `compaction` block, and the handler throws away a perfectly good message.

The agent runs on a message thread, the beta feature (header `message-threads-2026-08-12`) that holds a conversation on the server so each request carries only new messages. Normally, `stop_reason: "refusal"` on a thread calls for a new create request without the refused turn, because the API might already hold that turn.

A refused response with a `compaction` block is a different case. There, the summary itself was refused and the API stored nothing, so the usual after-refusal procedure doesn't apply. The handler should check for a `compaction` block before it drops or rephrases any turn.